"Check Token Validity" is step 1 of the four-step authorization validation flow in the Authorization Patterns reference of the Zoom plugin for Claude. The step asks two questions about the access token. If the token is expired, the application either refreshes it or re-authenticates. If the token has been revoked, the flow lists re-authentication alone. Scope validation, resource permission checks and the Zoom API call follow in later steps.